**Which webhooks cover a spent budget and a terminated session?**

Terse version: Claude Managed Agents. I need webhook names for a session reaching its budget and for a session terminating.

**Answer:** There is one webhook for each case in Claude Managed Agents (beta):

- `session.budget_reached` reports a session that reached its budget.
- `session.status_terminated` reports a session that terminated.

When you interpret a budget alert, remember that a Managed Agents budget amount is in cents, so "500" means $5. Verify the signature on each delivery of either webhook. Deliveries can be missed, so also list your sessions on a schedule. Sessions that merely go idle are reported by a third webhook, `session.status_idled`.